After wiring an assistant to every shared folder in the firm, a knowledge manager at a law practice finds that it still cannot explain how the senior partners make their calls. Jaclyn Rice Nelson, CEO of Tribe AI, offered an explanation for this kind of gap in Anthropic's case study on her company, which builds AI products for large enterprises. In many enterprises, she said, the knowledge and judgment are not documented. The task is therefore different from "Hey Claude, go connect to my Google Drive." She phrased the real one as "Hey Claude, we need to capture what's in people's heads." On her reasoning, the manager's next job is to capture the partners' judgment, since no folder holds it.